**Worked Example: A Teacher Prepares for the Course Quiz**

A fifth-grade teacher has reached the end of AI Fluency for pK–12 Educators on Claude Academy and wants to show a colleague that she completed it. Her plan starts from the result she wants and works backward.

*What will she be able to show?* A completion badge. Passing the course's final quiz adds the badge to her account, where she can view it and share a verifiable link with her colleague.

*What score does that take?* She needs 80% or higher on the final quiz.

*What should she review first?* She writes one check for each subject that the quiz covers:

- Can she say what AI Fluency means, and can she name places where generative AI falls short? The quiz revisits both.
- Can she recognize each of the 4Ds in an ordinary situation at school? The quiz deals with what every one of them looks like in everyday classroom and school scenarios, so she thinks through each in turn.
- Can she explain how to protect student data while using AI tools? This subject is also on the quiz.

She finds that she is least sure about the 4Ds and spends her review time there. Then she takes the quiz and scores above the 80% passing mark. The completion badge is added to her account, and she sends her colleague the verifiable link.